A cloud engineer named Sofía has AWS access keys and a session token in her shell, but no Anthropic API key. She needs to register her organization's trace collector for Claude.

On Claude Platform on AWS, the request that creates a telemetry destination, an OpenTelemetry endpoint for the organization, authenticates with AWS SigV4 request signing instead of an Anthropic key. curl handles it with these options:

```bash
curl https://aws-external-anthropic.$AWS_REGION.api.aws/v1/organizations/telemetry_destinations \
    -H 'Content-Type: application/json' \
    -H 'anthropic-version: 2026-10-21' \
    --aws-sigv4 "aws:amz:$AWS_REGION:aws-external-anthropic" \
    --user "$AWS_ACCESS_KEY_ID:$AWS_SECRET_ACCESS_KEY" \
    -H "x-amz-security-token: $AWS_SESSION_TOKEN" \
    -H "anthropic-workspace-id: $ANTHROPIC_AWS_WORKSPACE_ID" \
    -d '{"endpoint_url": "https://gateway.example.com", "workspaces": {"type": "all"}}'
```

`--aws-sigv4` names her region and `aws-external-anthropic`, `--user` carries the access key ID and secret, and `x-amz-security-token` carries the session token.